**Our main agent may fetch anything under `example.com`, but I'd like the summarizer subagent to stay off the forum subdomain. Do I have to copy the whole allowlist minus that host?**

No copying is needed. Put a blocklist on the summarizer's `web_fetch` entry in its agent toolset `configs`:

```json
"blocked_domains": ["forum.example.com"]
```

In a Claude Managed Agents (beta) multiagent session, an agent in the `predefined_agents` list of `subagents` that sets `blocked_domains` keeps the `allowed_domains` of the session's agent and is blocked from the named hosts within it. The summarizer can still reach `docs.example.com` but not `forum.example.com`. Each tool has its own list, so repeat the setting on the `web_search` entry if search should skip the forum too. One entry takes `allowed_domains` or `blocked_domains`, never both.